A SaaS vendor, a hardware distributor and a services firm have completely different playbooks, which is why the ip-legal plugin's setup skill ranks the company's business as the single most important context. Typing it out is optional: a link to the latest 10-K, a Wikipedia article, an "about" page or the company website will do, as will a single sentence covering what is sold, to whom, and how. Private-practice firms describe their main IP clients instead. The question opens Part 1 (practice-area mix, 1-2 minutes) of `cold-start-interview` in Anthropic's claude-for-legal repository.